**Using a managed identity to reach Foundry model deployments**

A managed identity can authenticate a self-hosted Claude Managed Agents server to Microsoft Foundry, and so can a workload identity on Azure Kubernetes Service or a service principal (`AZURE_TENANT_ID`, `AZURE_CLIENT_ID`, `AZURE_CLIENT_SECRET`). Assign the identity an Azure role on the Foundry resource that permits calling its model deployments. Make sure `ANTHROPIC_FOUNDRY_API_KEY` has not been set, because its absence is what leads the server to get a token through Microsoft Entra ID.